A defect in the first segment of a multi-segment AI video spreads to all the others when they share its audio. With QuickDesign's `--reference-audio` flag, segment 1's sound is locked into segments 2..N to keep the voice continuous, so a mispronounced word, off-brand framing, the wrong avatar identity or the wrong voice carries through the whole set. To catch such problems early, Claude pauses once segment 1 is rendered and continues only after the user confirms that it came out right. The QuickDesign CLI skill sets this out as Rule 9.